**Questions and answers about the Claude for Nonprofits plugin**

*What does the plugin consist of, and who helped make it?*
It is a set of skills and connectors for Claude, and it was built with about 30 nonprofits. The Claude changelog announced it in an entry titled "Claude for Nonprofits adds a plugin for fundraising, marketing, and hiring."

*Does it do anything to fit Claude to a particular organization?*
Yes. The plugin helps nonprofit teams set up Claude with the context and the policies of their own organization.

*Which parts of fundraising does it support?*
Support begins with finding funders and continues through proposals and reports. A team looking for funders, a team preparing a proposal, and a team writing a report are all doing work within that range.

*Is it limited to fundraising?*
No. The plugin also takes on work in marketing, in hiring, and in board support.

*Where should a team begin?*
The recommended opening move is to ask Claude to map where the organization keeps its information.

*Why does the map come before the fundraising or hiring work?*
The plugin's other skills build on that map. A team that wants help with a proposal, a marketing task, or support for its board is therefore advised to have Claude map the organization's information first and use the remaining skills afterward.